**Why a setting may be missing from an organization's effective settings**

A setting can be absent from the Claude Compliance API's list of effective settings because the organization's administrators have no way to change it. That happens, for instance, when Anthropic policy controls the setting, or when the organization does not have it available. Settings that report a compliance arrangement with Anthropic do not follow this rule and are treated as the exception. The behavior belongs to the `SettingRetrieveResponse` object returned by `GET /v1/compliance/organizations/{organization_id}/settings`.